**A colleague taking the Claude Enterprise deployment course keeps mentioning "Pluto." Is that a real customer, or some Claude feature I missed?**

Neither. Pluto is a fictional company that serves as the running example throughout the Claude Academy course "Deploying Claude Enterprise with Confidence." The course uses it so that every decision is shown on a concrete organization before you make that decision for your own company. You see each of the five rollout decisions (Structure & Identity, Access, Governance, Spend, and Visibility) on Pluto first. Your own choices, and who owns them, go into the course's work-along companion, a document filled in lesson by lesson that becomes your rollout plan.